**The `user` message after `tool_use` with a server call outstanding**

`tool_use` as a `stop_reason` on the Claude Messages API calls for one `user` message, even when a server tool or MCP connector call is pending. With async tools it can combine first results, running ones included, and late results of earlier calls:

```json
{
  "role": "user",
  "content": [
    { "type": "tool_result", "tool_use_id": "toolu_05", "status": "running", "content": "Job 14 started" },
    { "type": "tool_result", "tool_use_id": "toolu_02", "content": "Job 13: build succeeded" }
  ]
}
```

Answer any wait call immediately, since holding it delays the pending call.